**A new route brings a new hostname to cover**

Routing another MCP server through a Claude Enterprise tunnel creates a hostname such as `docs.abc123.tunnel.anthropic.com`, and the proxy's server certificate has to cover it. Whether that means extra work depends on the certificate type. A non-wildcard certificate must be renewed so that it also includes the added hostname. No renewal is needed when the proxy holds a wildcard certificate, for example the one that the setup component provides.